Going from a written description of an interface to a working interactive prototype is a job for Claude Design, and so is producing a single-page microsite or landing page. When a draft needs changes, a reviewer leaves inline comments right on the canvas and asks Claude to carry them out. Engineers can pick up the result afterward, because the design intent can be exported for Claude Code or for the development workflow they already use.